The Zoom Team Chat API is a user-level API, according to the API reference in the team-chat skill of the Zoom plugin, a partner-built Claude plugin in Anthropic's knowledge-work-plugins repository. The reference gives one endpoint for it, labeled "Send message":

```
POST /v2/chat/users/me/messages
```

The file is a lightweight set of pointers and defers to Zoom's official REST reference for the authoritative schema.